To keep Claude from illustrating what you've already grasped, state it in a single sentence of your prompt. An orbital mechanics student who already accepts that planets move faster close to the sun, and wants the cause, can say so; Claude then animates the cause. Naming existing knowledge this way shifts more of Claude's inline visual, the diagram it draws within its answer, onto the part still in question.